**Q: `ant auth print-credentials` just warned me that it couldn't renew the token. What was it attempting, and what now?**

Run `ant auth login` again. That is the fix for this warning.

Signing in with Claude's `ant` CLI stores a short-lived access token on your computer. Every time `ant auth print-credentials` runs, it looks at that token before doing anything else. If the token has expired, or is about to, the command renews it first. This is why a cURL header that calls the command inline normally needs no manual refresh:

```bash
-H "Authorization: Bearer $(ant auth print-credentials --access-token)"
```

The warning means that the automatic renewal failed, so the CLI needs a fresh sign-in:

```bash
ant auth login
```